# Questions from a new administrator about Claude Tag plugins

These answers cover the Claude Tag API, a beta for Claude Enterprise organizations only (header `experimental-claude-tag-2026-10-21`). A Claude Tag Bundle provides Claude with tools in the Slack channels and workspaces where it is attached, and it can load plugins into Claude's sessions there.

**Isn't adding a plugin just a configuration change?**
It goes further than that. A plugin can contain skills, hooks and MCP servers, and after it joins a Bundle, its hooks and MCP servers execute in the sessions that use the Bundle. Adding a plugin means adding code to Claude's work in Slack.

**What does that mean for our API keys?**
An Enterprise Admin API key with the `write:claude_tag` scope is able to change what code runs in those sessions. Handle it as a security-sensitive secret and restrict who has it.

**Where does a change to the plugin list show up?**
A change to a Bundle's plugins is recorded as a Claude Tag Activity Feed event. The reference for Claude Tag Activity Feed events is where to look up the specific event.

**We store our data outside the US. Can we add plugins with the API?**
No. Organizations that store data outside the US count among the organizations with restricted changes, which can't add plugins to Bundles through the Claude Tag API. Data location is one case within that category, so storing data in the US doesn't prove that an organization is unrestricted.

**Does the restriction affect removing plugins?**
It raises the stakes. An update replaces a Bundle's entire plugin list and removes whatever is omitted, and an organization with restricted changes might not be able to add any removed plugin back.